**Q: We set `cleanupPeriodDays`, yet a laptop that sat in a drawer for months still has old Claude Code transcripts on it. Is the setting broken?**

The setting is likely working as designed. Claude Code's retention sweep, the cleanup that deletes local data after `cleanupPeriodDays`, runs only when someone starts Claude Code. A computer where nobody launches it keeps its data. Some data also stays until someone deletes it, regardless of the sweep. To remove most session data sooner, sign in as that developer, quit Claude Desktop and every Claude Code session, and run `claude daemon stop --any` followed by `claude purge --all --yes` (`claude purge` needs Claude Code v2.1.288 or later). Wiping the computer clears it completely.